The key policy for a camping-gear rental site has already passed code review as a file in its repository, and the developer doesn't want to risk a copy-paste slip by moving it into a browser editor. The site's trip-packing assistant runs on Claude Platform on AWS and needs a customer-managed encryption key (CMEK) in AWS KMS.

The AWS CLI reads the policy straight from disk. With the file saved as `key-policy.json`, one call creates the key:

```bash
aws kms create-key \
  --region <REGION> \
  --description "Anthropic CMEK" \
  --key-usage ENCRYPT_DECRYPT \
  --policy file://key-policy.json
```

`<REGION>` is the key's region, which matches the workspace's region, and the key goes in the AWS account that hosts the organization. The output includes `KeyMetadata.Arn`. That value is the key's ARN, and whoever adds the key in the Claude Console needs it.